A neighbourhood cinema's ticket chat is crowded before each screening and silent while the film plays. On Saturdays, messages arrive every minute or two all day. The developer plans a timer that resends the long prompt constantly so replies always start fast.

The timer would send Claude API prompt cache re-warms: repeated `max_tokens: 0` requests that write the prompt prefix marked with `cache_control`. They are needed only when traffic has gaps longer than the TTL, the time a cache entry lives. On Saturdays, real requests come more often than every 5 minutes and keep the cache warm themselves, so the timer should stay off. Weekdays are bursty with long idle gaps, and two approaches fit. Either re-warm just under the TTL, which means at least every 5 minutes for the default cache, or switch to `ttl: "1h"` and re-warm less often.